**`docker buildx build` for `cma-filesync`**

`docker buildx build` with `--push` builds and publishes `cma-filesync`, the image that copies files in and out of Kubernetes sandbox pods for self-hosted Claude Managed Agents (Files API in preview). Run it in the top directory of the archive for the release you're running, with `$REGISTRY`, `$TAG` and `$PLATFORM` set as they were for the other images:

```bash
docker buildx build --platform "$PLATFORM" -f kubernetes/filesync/Dockerfile -t "$REGISTRY/cma-filesync:$TAG" --push .
```

Repeat the build from the new archive whenever you upgrade. Sandbox pods can't start if the image is missing.